**So Grab licensed Claude from Anthropic and that was the extent of the relationship?**

No. Anthropic's case study says the collaboration on Grab's Merchant AI Assistant went beyond licensing technology, and that Grab valued this in addition to model performance. The work with Anthropic included architectural support and shared evaluation frameworks. Chris Collard, Product Manager at Grab, described the arrangement this way: "Anthropic works alongside our teams to solve business challenges, making them a true strategic collaborator in our AI journey."